The `video-sdk/web` skill of the partner-built Zoom plugin for Claude, found in Anthropic's knowledge-work-plugins repository, has a defined scope: custom video sessions built with the Zoom Video SDK for Web. Embedded Zoom meetings fall outside it. If a user wants a custom UI for a real Zoom meeting, the skill tells Claude to route to the Meeting SDK web component-view skill at `meeting-sdk/web/component-view/SKILL.md`.